Re-sending a request that broke partway through could execute the same tool calls a second time. For that reason, when a stream fails after Claude has finished a text block or tool call, or begun one following its thinking, Claude Code holds on to what was completed and does not throw the turn away. It marks the kept output by adding an API error that states the cause and ends with `The response above may be incomplete.`